A script that matches specific text in an SDK's log output depends on that text staying the same. The Anthropic TypeScript SDK makes no such promise: both what a message says and how it is laid out may differ from one release to the next. Treat everything that its logging produces, at any log level, as a debugging aid only.